**Q: How do I handle task events cleanly in the Claude Agent SDK for Python, and how do I find out why a turn stopped?**

Version 0.1.46 of the Claude Agent SDK for Python helped with both. It added three message subclasses for task-related events: `TaskStarted`, `TaskProgress` and `TaskNotification`. They were introduced for better type safety when handling those events.

To learn why a conversation turn ended, inspect `stop_reason`, a field that the same version added to `ResultMessage`. Don't confuse it with `ResultMessage.terminal_reason`, which arrived later in version 0.2.126 and surfaced why the query loop ended, with values such as `"completed"` and `"max_turns"`.